The bookkeeper at a kayak-rental company asks the developer of its Claude-based booking assistant a direct question: when a refused request is resent to another model, what can that resend cost?

With fallback credit (beta on Claude Platform, header `fallback-credit-2026-07-01`), the answer depends on which of three recovery retries goes through. Each is tried only after the one before it gets a 400 error.

1. Continue the partial response, sending the refusal's credit token.
2. Resend the original request, again with the token.
3. Resend the original request with no token.

When retry 1 or 2 redeems the token, it is billed at cache read prices, which differ by model. Retry 3 gives up the credit and costs the normal price. It is skipped altogether when server tools have run, because it would run them again.